A supervising analyst has five minutes to review a batch of graphs for a new stock report. He asks which ones absolutely cannot be absent, and in what form they should appear.

Task 4 (Chart Generation) of the initiating-coverage skill in Anthropic's anthropics/financial-services repository labels four charts mandatory and non-negotiable, describing them as critical visualizations that must be present:

1. chart_03, Revenue by Product/Segment, as a stacked area chart.
2. chart_04, Revenue by Geography, as a stacked bar chart.
3. chart_28, DCF Sensitivity Analysis, as a 2-way heatmap.
4. chart_32, Valuation Football Field, as a horizontal bar chart.

The two revenue charts rely on the Task 2 financial model, and the other two rely on the Task 3 valuation. All four are among the 25 required charts and carry a star in the skill's lists.